Every morning Tomás opens his terminal in the same firmware folder and retypes the same long identifier so that his usage lands under the right claude.ai Project in the company's reports. The `--save` option of Claude Code's `/project` command ends the retyping. Run in the terminal, it keeps the Project for later sessions started in that folder:

```text
/project 4b1d7e2a-9c3f-4e8a-b6d1-2f5a7c9e0b13 --save
```

Sessions in other folders of the repository can use the saved Project too, and the command's confirmation says which ones do.

When the firmware work ends, `/project clear` stops using the Project. Because Tomás saved his, he runs this in the same folder:

```text
/project clear --save
```

The `/project` command requires Claude Code v2.1.345 or later, feature-flag fetching, and a session that can send a Project. It is available on Enterprise plans, depending on the organization's data and compliance setup.